**When the one-hour TTL pays off in Claude Code**

The one-hour TTL (time to live) for the prompt cache helps when you leave a Claude Code session idle and come back to it, because you skip the reprocessing that an expired prefix costs. It costs more on short bursts of work that never idle past five minutes. In that pattern the higher cache write rate applies while the longer cache lifetime goes unused.